Two emails land in a freelance bookkeeper's inbox on the same morning. One client answers a reminder about a late invoice and asks to pay in parts. A new client attaches a nondisclosure agreement to sign before work starts.

The inbox-manager skill in Anthropic's Small Business plugin routes these to two different skills. A customer replying about an overdue invoice goes to `invoice-chase`, which owns the collection thread and the payment arrangement. An email with a contract, NDA, MSA, or agreement attached goes to `contract-review`, which flags non-standard terms and produces a redline, a marked-up version of the document.

Both handoffs get a line in the bookkeeper's digest, the triage summary from inbox-manager. The plugin does not provide legal advice, and its outputs should be reviewed by the owner and, where appropriate, a qualified professional.